**What does a test app share with production?**

*First time with Claude Platform OAuth. If I register a second app to experiment with Linked billing, does it inherit my production app's test users and service account?*

No, each app keeps those to itself. A second registration has its own connections, test users, status, and operator service account, which is the non-human account that your back end uses to bill linked customers. A service account that already operates one app can't be reused, since each app needs its own.

You may not need the second app at all. Every new OAuth app starts in testing, so you can try linking on the production app with its test users. Linked billing is in beta, and a customer's connection works only with the app that they linked.